Consumer contexts, not enterprises, will see the first reliable agent-to-agent workflows, according to one outlook for 2026, and infrastructure like remote MCP (Model Context Protocol) servers will open wider ecosystems to agents. As connectivity grows, companies will face three tasks: streamlining and integrating their data, designing agent ecosystems of their own, and running change programs that cover people, technology and AI. These predictions were made by Boston Consulting Group (BCG) for Anthropic's 2026 State of AI Agents report.